Enable API Key, in the Claude API's beta organization API, is called with a POST request that has no body. The curl command below turns the disabled key identified by `$API_KEY_ID` back on, sending `Content-Length: 0`, the optional `anthropic-version` header and a bearer token. It does not work for archived or expired keys, and disabled Admin API keys need the Console.

```bash
curl https://api.anthropic.com/v1/organizations/api_keys/$API_KEY_ID/enable \
    -X POST \
    -H 'Content-Length: 0' \
    -H 'anthropic-version: 2026-10-21' \
    -H "Authorization: Bearer $ANTHROPIC_API_KEY"
```